A sound engineer has finished a voice spot for a local gym's Spotify campaign. The gym's owner also has a short video and some artwork. The owner needs all these files available for the ads and wants to see what was uploaded earlier.

In the Spotify Ads API plugin, listed in the Claude marketplace, the component for this is called assets. It uploads, lists and manages Spotify Ads API creative assets for ad campaigns. Creative assets here are of three kinds: audio, video and images.

The owner's files match those kinds. The voice spot is audio, the clip is video and the artwork is images. Since the plugin works through natural language, the owner can ask in conversation to upload the new files and to list the existing assets.